Three requests land at a market-research platform that serves Claude to its clients. The first client wants a model that requires 30-day data retention. The second wants a say in who holds its safety data. The third asks that its own staff, or the vendor's, look at anything safety monitoring flags.

All three are reasons to offer Enterprise Frontier Safeguards (EFS) to customers, a beta on Claude Platform. EFS fits when the customers you serve:

- want models with a 30-day data retention requirement,
- want to pick the holder of their safety data, or
- want monitoring findings reviewed by your team or theirs instead of Anthropic's.

EFS puts the safety data in a bucket held by the vendor or the client, and the bucket's holder does the reviewing. The vendor needs Anthropic's approval before it can offer EFS.